A junior analyst at an investment bank wants to type a question about a company the way he would ask a colleague, and to get back numbers he can check immediately. Kepler Finance is built for that use. It is a research platform for financial services, made by the startup Kepler, in which analysts ask questions in plain English and receive instantly verifiable answers. Two parts work together. Claude serves as the reasoning and interpretation layer, working out what the question means. Kepler's deterministic infrastructure serves as the trust and verification layer. Anthropic described the product in an April 30, 2026 article, which says the AI validates every number to the exact filing, page and line item.